**The Corporate Development Tear Sheet in the S&P Global Plugin**

Anthropic's financial-services repository on GitHub contains a partner-built S&P Global plugin, and one of its skills generates tear sheets: short company profiles delivered as Word documents and populated with S&P Capital IQ data. The skill's Corporate Development (Corp Dev) reference defines a target evaluation profile for an internal team that is assessing a potential acquisition. Its default length is 1-2 pages, on the reasoning that Corp Dev teams are comfortable with denser profiles and won't penalize a second page if the content is substantive.

The audience shapes the document. An IB/M&A profile tells a strategic story for a pitch, whereas the Corp Dev version is analytical and concentrates on strategic fit, meaning how the target's products, customers, technology and operations overlap with or complement the acquirer's. Its readers know their own company already. Their question is "should we buy this, and what would integration look like?"

Two writing rules follow from that question. The header carries a "Strategic Relevance" line, found only in the Corp Dev version, which is a single sentence synthesized from data on why the target is attractive to an acquirer. The skill asks for a neutral analytical voice instead of the target's marketing language, and for a framing of what an acquirer gets, not what the target is.

The Business & Product Overview follows a similar rule. Claude is told not to paste the CIQ (Capital IQ) company summary. It is to write one paragraph of 4-6 sentences on core products and the problem they solve, high-level technology or platform architecture, differentiators and moat, customer segments, and current strategic direction, all through an acquirer's lens so that overlaps and complements are easy to spot.